**Q: Zoom Meeting SDK for Web, Component View. `client.endMeeting()` is host only, yes? What are the other everyday methods?**

Yes. The zoom-meeting-sdk-web skill in the partner-built Zoom plugin marks `client.endMeeting()` as host only, and lists `client.leaveMeeting()` separately for leaving. Component View is the embeddable integration with a Promise-based API, and its common methods are these:

```javascript
const currentUser = client.getCurrentUser();
const participants = client.getParticipantsList();

await client.mute(true);
await client.muteAudio(userId, true);
await client.muteVideo(userId, true);

client.leaveMeeting();
client.endMeeting(); // host only
```

`getCurrentUser` and `getParticipantsList` return their values directly in these examples. The three mute methods are awaited: `mute` takes only a boolean, while `muteAudio` and `muteVideo` take a `userId` followed by a boolean.